A developer maintaining an internal code-migration bot is filling in the architecture notes for his team. The bot edits files and runs shell commands through built-in tools, and one blank line in the notes asks whether the service keeps data or retains none.

The bot runs on Claude Managed Agents, in beta, and uses its agent toolset, the built-in tools such as `bash` and `edit`. The relevant term is zero data retention, abbreviated ZDR. Claude Managed Agents, agent toolset included, is not eligible for ZDR, and there is one exception: self-hosted Managed Agents under Legacy ZDR. Unless his bot meets both parts of that exception, the accurate entry is "not eligible for ZDR." He can add that Managed Agents sessions are stateful resources whose transcripts persist until they are deleted.